**Staying signed in to Microsoft 365 across restarts**

Members who restart Claude Desktop stay connected to Microsoft 365 because the Claude for Government connector holds its sign-in tokens on the device in encrypted form. Removing those tokens takes one action, selecting **Disconnect**. A member who used brokered sign-in (the operating system's account picker) should not expect that action to remove the work or school account, which the operating system manages. It stays on the device, and the next **Connect** brings the account picker back.